**Q: I've used Claude Code for months and now want to build my own agent for an internal workflow, one where I decide what it can touch. Do I have to rebuild all the tooling from scratch?**

No, the Agent SDK exists for this. It is the best option for building custom agents for your own workflows, and those agents are powered by Claude Code's tools and capabilities. You get full control over three things: orchestration, tool access and permissions. That covers your wish to decide what the agent can touch. If all you need is several full Claude Code sessions running in parallel and watched from one screen, background agents do that. The Agent SDK is for fully custom workflows.